**Q: Must `structuredContent` on an MCP sampling tool result be a JSON object? My tool just returns a number.**

A number is allowed. On `ToolResultContent`, the Model Context Protocol (MCP) block that hands a tool's result back to the assistant during sampling, `structuredContent` is optional and typed `unknown`. It can be any JSON value: object, array, string, number, boolean or null.

There is one condition. If the tool defined a `Tool.outputSchema`, the value SHOULD conform to that schema, so check what your tool declares. The separate `content` array, which holds the unstructured result, is still required whether or not you add `structuredContent`. `ToolResultContent` is deprecated as of protocol version 2026-07-28 (SEP-2577); the specification keeps it for at least twelve months.